**We've run our books on a traditional ERP for years. Is Rillet just another one of those with some AI added afterward?**

Not according to how Rillet is described on Claude Marketplace. The listing draws a contrast with traditional ERPs (enterprise resource planning systems), which it says were designed solely for humans. Rillet, it says, was built from the ground up for both humans and AI agents to work together, so agents are presented as part of the original design. The listing also calls Rillet the agentic ERP built for Continuous Close, where "close" refers to the accounting work of closing the books. These are the claims of Rillet's own marketplace listing.